**Q: Why does an `anthropic_access` event list my organization twice? And are the workspace fields doubled the same way?**

The two fields identify the same owning organization in different formats: `organization_id` is a tagged ID (`org_...`) and `organization_uuid` is a UUID. These Access Transparency events, which record Anthropic personnel viewing your covered content, also name the owning workspace in two fields. `workspace_id` is a string or null. `workspace_uuid` is a UUID that is present only when the access was scoped to a workspace.

One caution applies if you verify events against the transparency log (beta), the append-only, signed record of these events. `workspace_uuid` isn't one of the log's leaf fields, so an inclusion proof doesn't cover it.